`IMeetingShareController::GetViewableSharingUserList()` is a method of the share controller in the Zoom Meeting SDK for Windows. As the partner-built Zoom plugin in Anthropic's knowledge-work-plugins repository shows it, the method returns an `IList<unsigned int>*` holding the IDs of users who are currently sharing. Callers read the list's size with `GetCount()` and fetch an entry by index with `GetItem()`.

```cpp
IList<unsigned int>* sharingUsers = g_shareController->GetViewableSharingUserList();

if (sharingUsers && sharingUsers->GetCount() != 0) {
    unsigned int userId = sharingUsers->GetItem(0);
}
```

Here `g_shareController` is an `IMeetingShareController*`.